The wrong tunnel's page is the only place where a certificate authority (CA) gets revoked during cleanup after a wrong MCP tunnel domain or ID in Claude Enterprise. The wrong tunnel is another tunnel whose ID or tokens your install or an added host used, that setup ran for, or that lists your CA. Even there, revocation has a limit: every token or CA that one of that tunnel's installs still uses must stay. Revoking a CA in use makes requests fail immediately.